**Q: Our proxy logs show a `fallbacks` field and an unfamiliar beta header on calls from self-hosted Claude Managed Agents. We never configured that. Will it break if the proxy rejects them?**

Both come from `inference.model_fallback` (`CMA_INFERENCE__MODEL_FALLBACK`), which defaults to `true` and applies only to the `anthropic` provider. While it is on, model calls ask for server-side fallback by carrying a `fallbacks` field and this header:

```
anthropic-beta: server-side-fallback-2026-07-01
```

A proxy that you name in `ANTHROPIC_BASE_URL` might refuse the field or the header. When it answers with a `400` or a `422`, the server repeats the call without them. To stop model calls from asking for server-side fallback at all, set `inference.model_fallback` to `false`.